**Checking whether the mismatch scenario applies to your plan**

Tomás manages a small architecture studio on a Claude Team plan. A colleague can't sign in through OneLogin, and a friend at a larger company suggests that the address used to create the seat probably differs from the address sent at login.

The friend is describing the OneLogin SSO/SCIM email mismatch. It arises when SCIM provisioning, which creates seats from OneLogin user profiles, and SAML single sign-on (SSO), which logs people in, pull the email from different profile fields. The scenario applies to Claude Enterprise plans and to Console organizations that use SCIM provisioning. Team plans don't have SCIM provisioning, so it doesn't apply to Tomás's studio, and he should look elsewhere for the cause. His friend, an admin on an Enterprise plan with SCIM, is the one who should compare the two mappings when logins fail.